**Check passed, merge still blocked**

Aisha, a frontend developer, has a pull request whose **Claude Approvals** check has passed, yet GitHub refuses to merge it and asks for more approvals. The repository's administrator had set GitHub to require three, thinking this would back up the approval policy.

GitHub and Claude Approvals count differently. GitHub can count Claude's approving review as one approval, but it doesn't count an author who fills a seat or an `@claude approve` comment. With a higher number set in GitHub, a pull request can stay blocked after the check passes.

Where the Claude Approvals check is required, the administrator should require no more than one approval in GitHub and ask for more people in the policy file's `seats`, by raising `count`:

```yaml
seats: [{ count: 3, from: [humans, "!pr/authors"] }]
```